Claude for Word sends conversations to Anthropic when the user signs in to the add-in with a Claude account and connects directly to Anthropic. What is sent includes the content that Claude reads from the Word document and any files the user attaches. The add-in also keeps chat history in the browser, and clearing that history removes only the browser copy. Messages and attached files that Anthropic keeps are not deleted by that action.